**My manager thinks that auditing our eval is a delay we can't afford. How do I argue for spending the time before we compare Claude setups?**

Put it in terms of hours against days. In practice, the most surprising eval results usually turn out to be bugs in the eval and not facts about the model. A team that skips the audit tends to find a startling gap between two Claude configurations, build theories about it and run follow-up experiments, only to learn that the difference was never real. An hour of auditing up front routinely saves days of chasing such phantom differences. It also gives you a useful habit: when a number looks astonishing, suspect the eval first.